**Q: My Zoom Video SDK project for Windows fails to build with "Unresolved external symbol". I'm guessing that's a linker setting and I just haven't linked the SDK's library. Correct?**

Yes. For the Zoom Video SDK on Windows, the partner-built Zoom plugin in `anthropics/knowledge-work-plugins` attributes "Unresolved external symbol" to `sdk.lib` not being linked. Its troubleshooting guide fixes the error with two entries in the project's linker settings:

- Additional Library Directories: `$(SolutionDir)SDK\lib`
- Additional Dependencies: `sdk.lib`

The first entry points the linker at the SDK's `lib` folder under your solution directory, and the second names `sdk.lib` as the library to link against.